**Q: We've been confirmed for Claude Opus 5.6 under Legacy ZDR, and we also make requests under the Cyber Verification Program. I assume the confirmation carries over to those?**

That assumption may be wrong. Eligibility to use Claude Opus 5.6 under legacy zero data retention (Legacy ZDR) might not extend to the requests you make under the Cyber Verification Program. The program has rules of its own for Legacy ZDR, so read them to learn how those requests are handled.

The distinction matters because Claude Opus 5.6 is a Covered Model. Covered Models require 30-day data retention unless your organization qualifies to use them with zero data retention.